`GET /v1/skills/{skill_id}` needs a current version to return, and an Agent Skill whose versions were all deleted under the `skills-2025-10-02` beta has none. After an integration migrates off that beta, the Claude API answers the request with a 400 error and leaves the Skill out of list responses. Both effects last until a version is uploaded to the Skill. Deleting the Skill remains possible in this state.